**Briefing: four output types that a policy-monitor sweep reads**

In Anthropic's claude-for-legal repository, the privacy-legal plugin's policy-monitor skill searches a team's saved outputs for practices that the privacy policy doesn't reflect. Each output type has a list of things to extract and a list of things to flag. As with everything the plugin produces, the findings are drafts for attorney review.

*Privacy Impact Assessments (PIAs).* Six items are extracted: data categories processed, purposes, third parties or subprocessors involved, retention periods, user rights implications, and conditions placed on the processing. The test is the same for all six. An item is flagged when it is not present in the current privacy policy commitments.

*Data processing agreement (DPA) reviews.* The reviews in scope are signed or approved ones. The sweep notes subprocessors added, agreed data locations, processing purposes covered, and any obligations to data subjects arising from the DPA terms. Its flags cover new processing categories, new data locations, obligations inconsistent with the policy and, where the policy names subprocessors, any that are not on the list.

*Triage results.* Outcomes of PIA REQUIRED and PROCEED are read for what was approved and for conditions that imply a public commitment. The skill's example of such a condition is "disclosure to affected parties required before launch". Approved practices outside the policy's coverage are flagged, along with conditions that require policy language.

*Data subject access request (DSAR) responses.* The sweep looks for data categories that earlier DSAR responses did not contain and for systems added to the systems list. The flag here is a data category that is collected but not stated in the policy.